# How to set Kubernetes resources for a single-session Claude Code runner

These steps apply to Claude Code self-hosted environments, a public beta on Team and Enterprise plans, in which runners inside your network execute cloud sessions. They cover the case where each runner serves one session, either at `--capacity 1` (the flag caps concurrent sessions, and 1 is the value recommended for hardening) or as an on-demand runner.

**1. Put one session's values in the container spec.** This block holds the suggested starting values, which you are free to change:

```yaml
resources:
  requests:
    cpu: "2"
    memory: 4Gi
  limits:
    cpu: "4"
    memory: 4Gi
```

**2. Place it on the right workload.** At `--capacity 1`, each runner's container gets one session's values. With on-demand runners, the values go on the workload that your `spawn-runner` hook submits, for example the pod template of a Kubernetes Job.

**3. Test the numbers against a real build.** A session's biggest and least predictable load usually comes from builds and tests. Run a build that is representative of your repository and measure its peak CPU and memory. If the peak leaves no room for the Claude Code process itself, increase that value.

**4. Keep one runner in each container.** With one runner per container, `limits.memory` acts as that session's own memory limit. The equivalent setting is `--memory` on Docker and `mem_limit` in a Compose file.

**5. Add up the limits on each host.** The containers' memory limits together should stay below the host's memory. If the host itself runs out, the kernel can kill processes anywhere on it.